Mei is a graduate student building a simulation with Claude Code. She has heard that the tool "collects usage data" and pictures snippets of her half-finished code and folder names landing in a dashboard somewhere.

Claude Code's usage metrics are narrower than that. They describe latency, reliability, and usage patterns. Her code, her prompts, and her file paths are never part of them. The metrics travel over TLS to Anthropic and to third-party logging infrastructure.

If Mei still prefers not to send metrics, one environment variable opts her out:

```bash
export DISABLE_TELEMETRY=1
```

The setting has a cost. `DISABLE_TELEMETRY` also turns off feature-flag evaluation, which can leave Remote Control unavailable. Remote Control syncs a session running on her machine across devices, so she should weigh whether she uses it first.